**Turn by turn: a cited conversation on the Claude API, and what each request costs**

A study app lets a student question long course readings through the Messages API with `claude-opus-5-6`. Citations, which tie each claim to a passage, are enabled on every document.

**Turn one.** The student uploads a long chapter, which the app sends as this block (Python SDK):

```python
{
    "type": "document",
    "source": {"type": "text", "media_type": "text/plain", "data": chapter_text},
    "citations": {"enabled": True},
    "cache_control": {"type": "ephemeral"},
}
```

Input tokens come out slightly higher than they would without citations, because the feature adds to the system prompt and chunks the document. Output stays lean. The quotes shown in each citation's `cited_text` field are not counted as output tokens, since the model writes a standardized internal format that is then parsed into quoted text and positions. Citations to the chapter carry `document_index` 0.

**Turn two.** A follow-up question resends the chapter along with the first answer. The `cache_control` setting on the top-level document block now pays off: a request with the same document benefits from the cached content and still receives cited answers. The citation blocks in the earlier reply cannot be cached directly, which is why the marker sits on the document. Their `cited_text` adds nothing to input tokens when passed back.

**Turn three.** The student attaches a second reading in a new user message. It is the first document in that message but the second in the request, so its citations carry `document_index` 1. The index runs from 0 across the document content blocks of all messages, and the app therefore keeps a single list of documents for the whole conversation when it resolves citations.